# Decision guide: matching a need to a Claude Code feature

Developers moving to longer Claude Code sessions meet several features that solve different problems. This guide starts from the need and names the feature that fits it.

**The task is large and its boundaries are not yet set.** Use plan mode. In Claude Code, plan mode is the way to scope work, and it is one of the tools for steering a long session.

**The session has gone in the wrong direction.** Open the rewind menu, which Claude Code provides for course-correcting.

**Claude needs standing instructions.** Write them in CLAUDE.md, and keep that file lean. The goal is a set of instructions that Claude actually follows.

**The same procedure comes up again and again.** Package it as a skill. Skills are where repeated procedures belong in a Claude Code configuration.

**Jobs differ from one another.** Pick the permission mode that suits each job, treating it as a choice made per job.

**A prompt should run on a schedule.** Set it up as a routine. Routines are scheduled prompts, and they run on Anthropic infrastructure.

**A job has to run inside your own pipeline.** Drop to headless mode, which is the option for work that needs your pipeline.

The last two entries both automate repeat work, so the deciding question is where the job must run. Anthropic infrastructure points to a routine, and your own pipeline points to headless mode. All of these choices are taught in the Claude Academy course Claude Code in Action.